**Architecture decision record: charts and web lookups for a commodity price digest**

*Context.* The digest service calls `claude-sonnet-5-6` on the Claude API. Morning jobs look up prices on the web and chart them. Evening jobs recompute totals from uploaded files and never touch the web.

*Decision 1: use Claude's code execution tool for computation.* It supplies a secure, sandboxed container in which Claude runs Bash and Python, issues system commands, writes code, and creates or edits files. Calculations, visualizations and uploaded-file processing all stay inside the API conversation. The feature is not eligible for zero data retention (ZDR), and container data is kept for up to 30 days.

*Decision 2: pick the version per job.* Evening jobs need only Bash and file operations, so they send `code_execution_20250825`, which acts identically on every supported model. Morning jobs use `web_search_20260209`. That tool, `web_fetch_20260209` and their later versions require `code_execution_20260120` or later as their code execution version, so the charting work uses `code_execution_20260120`. The same version or later is the choice for programmatic tool calling (sandbox code calling other tools) or REPL state persistence, both missing on Claude Haiku 4.5.

*Decision 3: add nothing for dynamic filtering.* In dynamic filtering, Claude trims search or fetch results inside the code execution environment before they enter the context window. The API provisions that execution itself whenever filtering runs. The morning jobs declare the code execution tool for their charts, not for filtering.

*Cost consequences.* Because morning requests contain `web_search_20260209`, they carry no code execution charge beyond standard token costs. That covers the filtering and also the charting code Claude runs directly. Evening requests contain no such web tool, so standard code execution pricing applies to them.